**Quick one for capacity planning: max stored size of a single MCP tool result, self-hosted Claude Managed Agents?**

8 MiB. That is the most a self-hosted Claude Managed Agents server stores for a result returned by a Model Context Protocol (MCP) tool. Anything bigger doesn't get stored in trimmed form, because responses over 8 MiB are refused and the model reads an error in place of the result.

Treat the figure as a storage ceiling only. It isn't a promise about how much the model sees, since long results are shortened and the model might read just a portion. If 8 MiB is more than you want the server to keep, lower `mcp.max_result_bytes` in the MCP server settings.